A backend engineer at a logistics firm had been waiting to let Claude call the company's own software, but her team split its workloads between two cloud providers and wanted a finished release before committing. On May 30, 2024, Anthropic announced that tool use was generally available. Tool use is the capability that enables Claude to interact with external tools and APIs. The release covered the entire Claude 3 model family, so she was not limited to a single model. It was offered in three places: the Anthropic Messages API, Amazon Bedrock, and Google Cloud's Vertex AI. Her team could start that day on any of the three, and Anthropic pointed developers to its documentation, its tool use tutorial, and the Anthropic Cookbooks on tool use.